Ingrid is building a research assistant that connects to her lab's Model Context Protocol (MCP) server. She hard-coded the addresses of the datasets it can read, and the list goes out of date whenever a colleague adds one. She would rather ask the server what it has.

The MCP 2026-07-28 schema defines a message for that: `ListResourcesRequest`, which the client sends to request a list of the resources the server has. It is made of four members, none of them optional:

```ts
interface ListResourcesRequest {
  jsonrpc: "2.0";
  id: RequestId;
  params: PaginatedRequestParams;
  method: "resources/list";
}
```

Ingrid's client sets `jsonrpc` to `"2.0"`, supplies a `RequestId` as `id`, uses the exact method string `"resources/list"`, and includes `params` of type `PaginatedRequestParams`. The server's answer replaces her hand-kept list.